Anthropic's small-business plugin addresses sensitive personal details in its shared file `small-business/shared/personal-data.md`. Medical, disability, leave-reason and protected-class details may be seen in a resume, a time-off request or a ticket, and the file says they are not carried into any score, note or output. It also states that the fair-screening rules of the `hiring-screener` skill apply.